DNS is the first thing to inspect in a Kubernetes cluster that will send self-hosted Claude Managed Agents sandbox traffic through a proxy. Sandbox nodes must have node-level DNS turned off, or sandboxes that can reach it won't pass their startup checks. Network policies of yours that permit cluster DNS must stop covering sandboxes. AKS clusters (Azure Kubernetes Service) also have requirements to meet for `gateway` mode. After that, change to the top directory of the archive for your installed release, confirm OpenSSL is 3.0 or newer, and install the egress gateway, `cma-egress`.